An administrator named Haruto is asked to review who changed an inventory agent's saved notes. His organization uses Claude through Google Cloud, and he isn't sure which credential to put in the request.

On Google Cloud (Anthropic managed), the beta List Memory Versions endpoint, which lists the recorded changes in a memory store, authenticates with a Google Cloud application-default access token. The `gcloud` command prints that token, and the shell places it in the `Authorization` header as a bearer token:

```bash
curl https://claude.googleapis.com/v1/projects/$ANTHROPIC_GOOGLE_CLOUD_PROJECT/locations/global/workspaces/$ANTHROPIC_GOOGLE_CLOUD_WORKSPACE_ID/invoke/v1/memory_stores/$MEMORY_STORE_ID/memory_versions \
    -H 'anthropic-version: 2026-10-21' \
    -H 'anthropic-beta: agent-memory-2026-07-22' \
    -H "Authorization: Bearer $(gcloud auth application-default print-access-token)"
```

The header has the same form as on the Claude API, where the bearer value is `$ANTHROPIC_API_KEY`. Here the output of `gcloud auth application-default print-access-token` takes that place.